Which matters more for a scientist's impact, the problem chosen or how well the work is carried out? One answer holds that an important problem executed well produces substantial impact, whereas a mediocre problem produces incremental impact even when executed brilliantly. That position, summarized as "Problem Choice >> Execution Quality", is the central insight of scientific-problem-selection, a skill in the Bio-Research plugin that Anthropic publishes in its knowledge-work-plugins repository on GitHub.